The Filevine API Connector for Claude is used to retrieve Filevine data and to work with it. Its Claude marketplace listing names five kinds of data explicitly: projects, contacts, documents, notes and tasks. The list is open-ended, since the listing adds "other supported Filevine resources and workflows" after those five.